A person using a supported Claude model outside the EU gets marked output just as a person inside the EU does, because marking covers every region where Claude is offered. The product also makes no general difference: Claude Code, Claude Cowork, Claude Tag, Claude, and Claude Platform (API) are all covered, though a particular platform or feature may lack support for a certain marking type. This worldwide, cross-product coverage describes the machine-readable marks (embedded text watermarks and C2PA Content Credentials) in Claude-generated content.